**The two-minute wait before leaving an SSH session**

The two-minute wait is the step that prepares a Claude Desktop SSH session task of six hours or less to run unattended with a Claude account. In an SSH session, Claude Code runs on a remote machine under a sign-in that expires. Before you close your laptop or quit Desktop, send your last message. After Claude starts to respond, wait two minutes, which lets Desktop renew the sign-in on the remote machine.